**The database in two of Anthropic's examples: rules and stand-ins**

Databases come up twice in the appendix of Anthropic's guide "Scaling agentic coding across your organization". The sample project-level CLAUDE.md, a Markdown file describing a sample cloud task scheduler, treats the database as something governed by written rules. The sample authentication tests, from the guide's test-driven development example, replace the database entirely.

Within the CLAUDE.md file, three headings mention it. Development Environment, after specifying Node.js 18+ with nvm for version management and `npm run setup` for initial configuration, states that "All database changes require migration files in `/migrations`". Claude Code Guidelines forbids committing database credentials or API keys in code. Architecture Notes says that database queries should use connection pooling for performance, and lists this next to two other design points: Redis queues handle job management for task scheduling, and all external API calls must include retry logic and timeouts.

The pytest tests never reach a real database. A function marked `@pytest.fixture` constructs `AuthSystem` with `db_connection=Mock()`, and each test that needs a database answer decides what the fake returns. The successful registration test, for example, stubs two calls:

```python
with patch.object(auth_system.db, 'user_exists', return_value=False):
    with patch.object(auth_system.db, 'create_user', return_value=True):
        result = auth_system.register(**valid_user_data)
        assert result['success'] == True
```

The same `patch.object` pattern also stubs internal methods such as `_verify_password` and `_verify_reset_token`. Expected errors are caught with `pytest.raises(...)`, and the reset email is never actually sent: the test patches `_send_reset_email` and verifies the call with `assert_called_once()`.